**Personal and Organization sections in the environment picker**

Personal and Organization sections were added to the environment picker in Claude Code on the web with the Claude Code 2.1.277 release of September 18, 2026. The two sections appeared on Team and Enterprise plans. In the same update, admins gained the ability to share a personal environment with the organization.